A cosmetics brand already reaches Claude through Amazon Bedrock, and its developer wants an in-app shopping assistant without changing that arrangement. Claude for commerce, Anthropic's open-source blueprint for shopping and merchant agents, comes in three implementations, and the choice among them determines where the agent can run.

The Messages API runtime and the Claude Agent SDK runtime both work against the Claude API, Amazon Bedrock, Claude Models on Google Cloud (Google managed), Microsoft Foundry, or a gateway that the company operates itself. The third path, Claude Managed Agents, runs on the Claude API.

For this brand, that means forking either the Messages API or the Agent SDK implementation and pointing it at Bedrock. Choosing the Managed Agents implementation would put the agent on the Claude API instead. The blueprint is a reference implementation to adapt, not a supported product or hosted service.